**Help me translate this Claude Enterprise limit row into plain English**

*It came from `GET /v1/organizations/spend_limits/effective`:*

```json
"amount": "50000",
"currency": "USD",
"period": "monthly",
"source": { "type": "seat_tier", "seat_tier": "enterprise_standard" },
"spend_limit_id": "spl_01XyZaBcDeFgHiJkLmNoPq",
"period_to_date_spend": "31402.5"
```

This member may spend $500.00 per month and has spent about $314.03 so far this month. The Spend Limits API writes money in minor units, cents for USD, so divide both strings by 100.

`source` says where the limit was resolved from. Here it comes from the member's seat tier, `enterprise_standard`. A per-user override would show `user` as the type. To inspect the configured limit behind the row, pass the `spend_limit_id` to `GET /v1/organizations/spend_limits/{spend_limit_id}`.